Four follow-ups are set off by a donor's first gift in one Texas food bank's workflow: a thank-you, a survey at one week, an invitation at three months to give monthly, and an anniversary note at one year. About a day of manual work would have been needed to build it, by its owner's estimate. Instead, it was complete when he came back to a Claude Cowork session he had left running one evening. A Claude customer case study names him as Jay Martin of Montgomery County Food Bank.